**Branching from a linked worktree in Claude Code**

A Claude Code session that is already working inside a linked git worktree can produce a new worktree based on that worktree's commit, even when the main checkout sits on a different one. This happens when settings.json contains `{"worktree": {"baseRef": "head"}}`. In that situation the main checkout's `HEAD` is not the starting point, because `worktree.baseRef` resolves `"head"` against the linked worktree the session is in.